What should be saved per agency? A developer of a property-listing writer is sketching that record now that agencies pay for their own Claude usage through Linked billing (Claude Platform OAuth, a beta service). The first draft has two strings and nothing else.

Anthropic's Python refresh sample keeps six fields for each connection, the record that ties a customer's Claude organization to one of your user profiles:

```python
from dataclasses import dataclass, field

@dataclass
class ConnectionTokens:
    refresh_token: str = field(repr=False)
    access_token: str = field(repr=False)
    expires_at: int  # Unix seconds
    refresh_expires_at: int  # Unix seconds
    on_hold: bool = False
    hold_reason: str | None = None  # "lost" or "invalid_grant"
```

`field(repr=False)` keeps both tokens out of the printed object, which matters because anyone holding an access token can bill that customer until it expires. `on_hold=True` means that the refresh token might have been used, and `hold_reason` says why. Storage is yours: write `load_tokens(connection_id)` and `save_tokens(connection_id, tokens)` against your own secret store.